**I'm brand new to Zoom Virtual Agent, and my code keeps finding that `window.zoomCampaignSdk` is undefined. What am I doing wrong?**

Your code is probably running too early. The Virtual Agent troubleshooting guide in the Zoom plugin for Claude (in Anthropic's knowledge-work-plugins repository) lists an undefined `window.zoomCampaignSdk` as the symptom of an SDK that is not ready.

Its fix has two parts. First, register your logic only after the `zoomCampaignSdk:ready` event, so that nothing touches the SDK object before that signal arrives. Second, prefer `waitForReady()` when it is available. That preference is conditional: where `waitForReady()` isn't available, you are left with waiting for `zoomCampaignSdk:ready` before you register any logic.